**Test case: new-user sign-up from a published Claude connector listing**

**Feature under test.** Sign-up from your connector, part of Signing in with Claude (beta). Claude offers a **Continue with Claude** dialog box when someone adds the connector. This case runs after Anthropic has turned that dialog box on for the listing.

**Preconditions**

- The Claude account is on a Free, Pro, Max, or Ultra plan.
- That account doesn't have the connector and has no account in your product.
- The browser isn't logged in to your product.

**Steps**

1. Add the connector from the listing.
2. Click **Continue with Claude** and finish connecting.

**Expected result.** The pages match those seen on the connector's test page on claude.ai.

**If step 2 offers no dialog box.** Confirm first that Anthropic has turned it on. When that happened under 2 hours ago, wait and rerun the case. Then rule out the account, since Claude skips the dialog box for someone who:

- has the connector already and has completed sign-in to your product (removing and re-adding the connector brings it back);
- belongs to a Claude Enterprise organization;
- is adding the connector for an entire Team organization, whose members see it when they first connect;
- has an admin managing how members sign in to the connector.

An Enterprise account that saw the dialog box on the test page proves nothing about the listing, because the test page can display it for Enterprise accounts too.

**On failure.** Ask Anthropic support to switch the dialog box off while you fix the cause. Switching it off takes about 2 hours.

**Reset.** Before rerunning as a new user, remove the connector from Claude, delete the test account in your product, and log out.